**Prompt cache misses and cache diagnostics on the Claude API**

Prompt caching on the Claude API lowers latency and cost significantly, under one strict condition: the start of the prompt, called the prefix, must match a recent request byte for byte. Ordinary application changes break that match easily. A tool list that comes out in a different order, a timestamp written into the system prompt, or a revision to a message earlier in the conversation can each invalidate the cache, and they do so silently.

A developer who has no further tooling sees exactly one symptom. The usage field `usage.cache_read_input_tokens` falls to zero, and that number says nothing about which part of the request changed.

Cache diagnostics is the feature that supplies the missing information. You give the API the `id` of your previous response, and it compares the two consecutive requests and names the place where they parted: the model, the system prompt, the tools, or the message history.

The mechanism is a fingerprint, a lightweight record of a request, and it works in four steps:

1. A request arrives carrying the `diagnostics` object, and the API stores its fingerprint under the `id` of the response.
2. The following request sends that `id` as `diagnostics.previous_message_id`.
3. The API builds a fingerprint for the new request and compares it with the one it stored.
4. The response comes back with its own `diagnostics` object, which describes the first point of divergence.

With that report, the fix can target the root cause directly. If the divergence lies in the tools, for instance, you examine how the tool list is assembled and do not have to guess among every component of the prompt.